Priya has just taken over infrastructure for a logistics company and wants her Terraform configuration to read the access groups that exist in the company's Anthropic organization.

The Anthropic Terraform provider, which manages an Anthropic organization as code, includes a data source for this: `anthropic_beta_rbac_groups`. A data source is a Terraform block that reads existing information. This one returns RBAC (role-based access control) Groups in `items`, a read-only attributes list.

```hcl
data "anthropic_beta_rbac_groups" "all" {
}
```

Priya's configuration must use `source = "anthropics/anthropic"`, and `terraform init` then installs the provider from the Terraform Registry. That is the only official source address; a provider installed from another address could read her Anthropic credentials. The provider is in public beta, and Anthropic warns that breaking changes may require updates to her configuration.